People keep asking Oskar how to install his Claude Code plugin, because its README never says. He validates the plugin in a strict CI check and does not want a README gap to fail the build.

Claude Code 2.1.295 (October 8, 2026) added advice to the validator for this case:

```bash
claude plugin validate
```

When a plugin's README has no install line, the command prints the line to paste. The advice never changes the exit code, even with `--strict`, so Oskar's CI result stays the same and he must read the output to see the suggestion.

His users gained something too. The same release made `claude plugin install`, `enable`, `disable` and `marketplace add` warn when the settings file they write to does not load.